Before requests that had zero data retention (ZDR) are switched to a workspace with 30-day retention at a platform's own choice, the affected customer has to hear about it. On the Claude API, this concerns end customers, the platform's customers who obtained ZDR by applying to Anthropic. Informing the end customer and then moving their requests to the 30-day retention workspace is the procedure for no longer offering them ZDR.